Claude Opus 5 verifies its work well without being told to. Self-check instructions, such as "Before you finish, verify your answer against [test criteria]," should therefore be removed from prompts for this model. Left in place, they can cause over-verification, meaning more checking than the task needs, which costs additional tokens and increases latency.